Samuel keeps a spreadsheet of wrong answers that his Claude app gave to real warehouse queries. An LLM judge, a second model that scores answers against written rules, flags them in a nightly sample of live traffic. The list grows, while his test cases haven't changed since launch.

Each answer the judge marks incorrect should become a new eval case, an input paired with the answer expected for it. The process has two steps: write the expected answer for that input, then add the case to the full suite, the complete set of cases that runs whenever the prompt or the model changes.

Cases from real failures keep the suite close to real use. Live traffic shows Samuel what his suite misses, and each failure he moves from the spreadsheet into the suite narrows that gap.